Ingrid's build team keeps temporary files on a large scratch disk. To spare everyone the setup, she committed a `TMPDIR` entry to the `env` block of the repository's `.claude/settings.json`. After an update, Claude Code stopped picking it up.

Claude Code 2.1.251 (August 28, 2026) changed project-level `.claude/settings.json` so that its `env` block no longer sets `CLAUDE_CONFIG_DIR`, `CLAUDE_CODE_TMPDIR`, or `TMPDIR`/`TMP`/`TEMP`. Three places remained for these variables: the shell, user settings, and managed settings.

Ingrid removes the entry from the project file. Each developer can set the variable in a shell before starting:

```
export TMPDIR=/scratch/tmp
claude
```

They can also put it in their own user settings. To cover the whole team at once, an administrator can set it in managed settings instead.